The finance lead of a growing company looks at outside counsel bills and asks how much of that money pays for reading time. Anthropic's case study on Spellbook describes the old arithmetic: before large language models, a single agreement could absorb 10 hours of a lawyer's time, and at a top firm where a partner bills $1,000 an hour, that made it a $10,000 document. According to the same case study, Spellbook's Claude-powered contract agents cut the time to complete an agreement 10x, from roughly 10 hours of lawyer work to about one. The $10,000 figure applies to top-firm partner rates, so the finance lead should read the hours saved as the general claim and the dollar amount as one illustration of it.